**Q: I always quit and relaunch Claude Code to pick up fresh AWS credentials for Claude Platform on AWS. That's the only way, right?**

A restart isn't needed, provided `awsAuthRefresh` is configured. That setting stores your AWS login command in a settings file such as `~/.claude/settings.json`:

```json
{
  "awsAuthRefresh": "aws sso login --profile my-profile"
}
```

Once it is set, you can trigger a refresh from inside the session:

1. Run `/login`.
2. Select **3rd-party platform**.
3. Under **Using 3rd-party platforms**, select **Claude Platform on AWS · refresh credentials**.

Claude Code runs the configured command and re-reads your AWS credentials while the session stays open.